To confirm whether an MCP tunnel's token has been displayed or replaced, you can check an audit record, because neither action goes unlogged. The token is what the tunnel stack inside your network presents when it dials in. On Claude Platform (MCP tunnels research preview), each time it is revealed in the Claude Console, and each time it is rotated for a new one, the event is recorded in the organization's Compliance API activity log.